A head of engineering is comparing AI vendors and cares about what happens after the contract is signed. She is looking for a customer's own account of working with Anthropic's staff to improve results.

Intuit offers one. To further optimize Claude's performance for TurboTax, Intuit collaborated extensively with Anthropic's team. Nhung Ho, Intuit's Vice President of AI, describes the experience in Anthropic's case study: "Anthropic provides exceptional support, giving us direct access to expert researchers who help us get the most out of Claude."

Ho ties that access to results: "Our close partnership has been instrumental in pushing output quality for our customers." The case study lists increased performance and output quality through the partnership with Anthropic among Intuit's outcomes. This account describes Intuit's own engagement with Anthropic.